**Q: I'm new to this. Once a developer signs in to our organization from Claude Code, can they use our model provider straight away?**

Not from that sign-in alone. It tells Claude Code where to send model requests, meaning the provider or gateway on the Enterprise Admin Console's **Connection** page, but it doesn't give the developer access there. What's needed depends on your connection:

- **A gateway, or an Amazon Bedrock proxy that uses Identity provider sign-in (OIDC):** each developer must be able to sign in to that gateway or proxy.
- **In-app Google, Workforce Identity, or Entra ID sign-in:** you, as the admin, prepare in-app sign-in to the cloud provider.
- **Any other cloud provider connection:** each developer needs cloud credentials.